`BetaStopReason.MAX_TOKENS` identifies a turn that hit the token limit, and the beta tool runner in the Claude API's Java SDK can retry such a turn. On that branch, `setNextParams()` keeps the truncated message out of history and re-sends the same conversation prefix with a larger budget. The ceiling of 8192 is this example's own choice. Because only the `max_tokens` branch mutates state, normal turns are appended automatically and the runner exits when no tool calls remain.

```java
long ceiling = 8192;

for (BetaMessage message : runner) {
    if (BetaStopReason.MAX_TOKENS.equals(message.stopReason().orElse(null))) {
        long current = runner.params().maxTokens();
        if (current >= ceiling) {
            break;
        }
        long doubled = Math.min(current * 2, ceiling);
        runner.setNextParams(runner.params().toBuilder()
            .maxTokens(doubled)
            .build());
    }
}
```